**When a tool hands Claude far more data than the question needs**

If one lookup fills the context with records unrelated to the task, the Claude API application pays input tokens for all of them. The fix lies in the tool's interface. A list tool should take `limit`, `fields` and `date_range` parameters so that a call can ask for less. A tool that dumps a whole collection, such as `get_all_policies()`, is better replaced with one that fetches a specific item, such as `get_policy(claim_id)`. The name for that second style is a narrow accessor.